"Anthropic will surely catch it if something goes wrong in there," says a developer at an esports tournament platform, whose bracket-building agent runs scripts in the company's own containers. The setup is a Claude Managed Agents environment of type `self_hosted`, where tool execution happens on customer infrastructure, and the assumption fails in four places.

Anthropic cannot quickly revoke an environment key (`ANTHROPIC_ENVIRONMENT_KEY`, the worker's credential) once it has leaked. It cannot verify the container image or the supply chain behind it. It cannot sandbox the tools as they execute inside the company's container. And it cannot enforce retention of tool output after that output reaches the company's infrastructure.

The team covers each gap itself: keep the key in a secrets manager and rotate it on exposure, vet the image, harden the container with a least-privilege tool process, and set its own log retention and redaction.